Reading through server logs he inherited, a support engineer at a recruiting firm finds strings like `webinar.ended` and `user.created` in messages from Zoom. He wants a quick way to tell what each one refers to.

These strings are webhook event names, the labels on notifications that Zoom sends when something happens. In the webhooks reference of the Zoom plugin, a partner-built Claude plugin in anthropics/knowledge-work-plugins, the names follow a `resource.action` pattern. The part before the dot names the thing involved, and the part after the dot names what happened to it.

He can split each name at the dot. In `meeting.started` the resource is a meeting and the action is starting. Likewise `recording.completed` concerns a recording, `user.created` concerns a user, and `webinar.ended` concerns a webinar. The four prefixes match the reference's four groups of events.